`limits` is a list of `{type, value}` pairs attached to every group in a response from Claude's Rate Limits API. In each pair, `type` names the limiter and `value` gives the configured limit. Limiter names include `requests_per_minute`, `input_tokens_per_minute` and `output_tokens_per_minute`. The numbers below come from a sample response.

```json
"limits": [
  { "type": "requests_per_minute", "value": 4000 },
  { "type": "input_tokens_per_minute", "value": 10000000 },
  { "type": "output_tokens_per_minute", "value": 800000 }
]
```